Deployment run records, identified by the `drun_` prefix, are written by Claude Managed Agents (beta header `managed-agents-2026-04-01`) for every attempt to trigger a deployment, whatever the result. That makes failures auditable independently of the session lifecycle. When the attempt succeeds, the record holds the `session_id` of the session it created. When it fails, the record holds an `error`, and the `type` of that error explains why session creation was rejected.